Every line that the agents in a garden design app produce gets copied to a text file the moment it streams in. The developer wrote that logger out of fear that the conversation would vanish once the planting plan was finished.

With Claude Managed Agents (beta, header `managed-agents-2026-04-01`), the record stays on the platform. Sessions are stateful resources, so their transcripts persist until you delete them. To see later what the soil-analysis agent did, list the past events of its session thread, the per-agent thread inside a multiagent session. In Python:

```python
for event in client.beta.sessions.threads.events.list(
    thread.id,
    session_id=session.id,
):
    print(f"[{event.type}] {event.processed_at}")
```

Use the list for history, since a thread's live stream doesn't replay earlier events. Persistence also means that removal is the developer's job: old design transcripts remain until she deletes them.